On his home computer, Owen set up Claude Desktop so that it could read his folder of manuscript drafts. Later, in a café, he opened the Claude mobile app and asked about chapter four, and the tool was missing. It was absent from Claude in the browser too.

Nothing is broken. What Owen installed is a desktop extension, a connection that runs locally on the computer. Desktop extensions are available only in Claude Desktop and Claude Code. They do not work in Claude on the web or on mobile.

To work with the local folder, Owen should use Claude Desktop or Claude Code. If he wants access from his phone, the connection type that covers every surface is the remote connector, which fits cloud services that he signs into, such as Notion, and needs no extra setup once connected.